**Never set any permission on my custom tools in Claude Managed Agents. What am I getting?**

You are getting `always_allow`, the default `permission_policy` for a custom tool (a tool that your own application runs). The field accepts two other values, `always_ask` and `auto`. Each tool carries its own policy, written in its definition beside `input_schema`, so one agent can mix policies across its tools:

```json
{
  "type": "custom",
  "name": "cancel_booking",
  "description": "Cancels a hotel booking by ID.",
  "input_schema": {
    "type": "object",
    "properties": {
      "booking_id": { "type": "string" }
    },
    "required": ["booking_id"]
  },
  "permission_policy": { "type": "always_ask" }
}
```

Without the `permission_policy` line, `cancel_booking` would be `always_allow`.